Elicitation is a client feature of the Model Context Protocol (MCP) that lets a server request specific information from the user on demand. The server pauses its operation, asks for the inputs it lacks, and carries on once it has them. It therefore neither needs every detail up front nor has to fail when data is missing. A server that books travel, for instance, can use elicitation to ask for an airplane seat preference, a room type or a contact number before finalizing the booking.